**Reading whole files to find one function**

Elena works in a large typed codebase. She watches Claude Code open file after file to locate a definition, and she learns about type mistakes only when she compiles.

Code intelligence addresses both problems by connecting Claude to a language server. After each file edit, type errors and warnings load into context. When Claude looks up a symbol, definition, reference, and type information loads on demand.

The context cost is low. Symbol lookups often replace broad file reads, so net context use can even go down.

One step is required first: the LSP tool stays inactive until a code intelligence plugin for the language is installed. Elena needs to install the plugin for her language before Claude Code gets these diagnostics and lookups.